# "Who did that?" Tracing plugin activity made through the Plugins API

Administrators of Claude Enterprise organizations, the only ones with access to the Plugins API, sometimes look for a record in the wrong place. Four such cases follow.

**An installation setting changed, and the object names nobody.** An installation setting controls who can use an organization-owned plugin. Its `plugin_installation_setting` object holds `type`, `plugin_id`, `target`, `installation_preference`, `created_at` and `updated_at`. It has neither an actor nor an `id`, and the pair `(plugin_id, target)` addresses it. The actor appears on the `plugin_installation_preference_updated` activity event.

**The plugin's `updated_at` stayed the same after a setting was written.** That is expected. The write does not alter the plugin's timestamp and is recorded on the Activity Feed. If the write returned `404` for a group, check that the group is visible in `GET /v1/organizations/rbac_groups`.

**An archive was downloaded, and the feed shows nothing.** The Compliance API Activity Feed does not record downloads of organization-owned plugins' archives. For member-owned plugins it can record a `claude_plugin_archive_accessed` event, but the API returns the files even when nothing is recorded. The feed is therefore not a complete download log. When the event exists, it gives IDs for the key (as `api_actor`), the plugin, its marketplace, the version and the owning member, and it contains no names.

**The same version shows many `claude_plugin_archive_accessed` events.** Every repeated download can add one, so a script may be fetching the archive again and again. Repeats gain nothing, because a version's files never change, and each one counts toward the limit on read requests. Download a version once, and list the plugin's versions only when its `served_version_id` or `latest_version_id` is an ID that you have not seen before.